`storefront_mcp_server.py`, the script behind storefront-mcp-server in the `anthropics/commerce-agents` repository, sits in the middle of a four-stop request path. A shopping agent hosted on Managed Agents sends its tool call to the script by MCP over streamable HTTP. The script hands the work to a `StorefrontBackend`, and that backend is what reaches your own systems. The order is therefore hosted agent, `storefront_mcp_server.py`, `StorefrontBackend`, and finally your systems.